The new head of communications at a dental software firm asks which of the company's many documents should count as the real rulebook for how it writes.

In Tribe AI's Brand Voice plugin for Claude Cowork, the discover-brand skill's source ranking calls such documents AUTHORITATIVE: official, approved brand documentation with the highest trust level, a weight of 1.0. Several signals mark them. They are published style guides or brand books; they were authored or approved by the C-suite or marketing leadership; they live in an official "Brand" folder or Confluence space; they carry version numbers or approval dates; or other documents refer to them as "the brand guide". Examples given include "Acme Corp Brand Guidelines v3.2.pdf" and an "Official Style Guide" page in a Confluence Marketing space. A versioned guide approved by her CEO fits this category.